**We're still pinned to claude-opus-4-6 and claude-sonnet-4-6. Must we upgrade to a 5-series model before Claude can call our tools from code?**

No upgrade is needed, since both of those models support programmatic tool calling, the Claude Platform feature in which Claude's code invokes your tools from a code execution container.

Supported Opus models: claude-opus-5-6, claude-opus-5-5, claude-opus-5, claude-opus-4-8, claude-opus-4-7, claude-opus-4-6 and claude-opus-4-5-20251101.

Supported Sonnet models: claude-sonnet-5-6, claude-sonnet-5-5, claude-sonnet-5 and claude-sonnet-4-6.

The version to watch is the tool's: your request must include the code execution tool at `code_execution_20260120` or later, whichever of these models you pick.